`BetaAbstractBrowserToolset20260801` is the abstract class that the Anthropic TypeScript SDK provides for its beta browser toolset, `browser_toolset_20260801`. A developer subclasses it to write a driver, the code that actually reaches a browser and carries out the model's actions. The class is what the SDK supplies; a working driver and a URL policy are not included, and both come from the developer. For a concrete starting point, the `anthropics/claude-quickstarts` repository on GitHub holds an example driver built for the Chrome DevTools Protocol.